"no commits yet — fills in once the branch is cut" is the text shown as per-PR detail while a project is still a proposal with no open pull requests; it takes the place of made-up SHAs. During that stage the Workstreams tab lists the planned PRs by their X.Y stage numbers, with `next` pills. This is how the project-artifact skill in the anthropics/claude-plugins-official repository handles a status page built before any PR is open.